Sofia's MCP tool backs up three databases, one at a time, and each backup takes 10 minutes. It sends a progress update, a short message on how far along it is, after each database. That worked with Claude Code on her laptop over stdio. After the team moved the server to a URL, calls began failing during the first backup.

Claude Code's idle timeout, the longest a tool may stay silent, defaults to 30 minutes over stdio and five minutes over HTTP. Her 10-minute gaps exceed the second limit. Updates should arrive often enough that the timer never gets close to the timeout. Spacing them well under five minutes apart covers both defaults.

Since one backup takes several minutes, the tool should report while it waits, for example calling `await ctx.report_progress(seconds)` from the MCP Python SDK every 30 seconds, with a maximum wait in case a backup never finishes.